A storage bill prompts the lead developer of a recipe-recommendation site to cut review-file lifetime from the default to 365 days. He expects the change to govern new files and leave the existing ones alone.

That expectation is wrong for customer-owned storage on Amazon S3, the Enterprise Frontier Safeguards (beta) option that places data in a bucket in your own cloud account. `ReviewExpiryDays`, named `review_expiry_days` in Terraform, is the number of days after which Safety Case files and your team's responses expire, and a new number also applies to the files already in the bucket. Dropping from 2,555 to 365 can therefore expire older files and remove earlier versions.

Before lowering it, he should consider what the bucket already holds. Files expire even when their review isn't complete, so he should also ask the Anthropic account team before choosing a low number.